Marcus, an IT director at a university, leaves new AI models switched off until his team has reviewed them. He asks whether his Claude Enterprise setup will stay exactly as it is or change on its own at some point.

When Anthropic announced Claude Opus 5.6 and Claude Sonnet 5.6, it set a date for Enterprise organizations. The two models started off by default. The announcement stated that on January 5, Enterprise access and defaults would update based on each organization's current settings. An owner could prevent that update only by opting out first, before the date arrived. For Marcus, the choice belongs to an organization owner, and the timing matters: the opt-out has to come ahead of January 5.